**`retrieve`, `update` and `delete` on the beta memories client (Anthropic Rust SDK)**

`retrieve`, `update` and `delete` on `client.beta().memory_stores().memories()` in the Anthropic Rust SDK all address one memory at `/v1/memory_stores/{memory_store_id}/memories/{memory_id}`. `retrieve(MemoryRetrieveParams)` sends `GET`, and `update(MemoryUpdateParams)` sends `POST`; awaiting either returns `BetaManagedAgentsMemory`. `delete(MemoryDeleteParams)` sends `DELETE` and returns a different type, `BetaManagedAgentsDeletedMemory`. All three belong to the beta part of the SDK.

```rust
// params: MemoryUpdateParams
client.beta().memory_stores().memories().update(params).await
// returns BetaManagedAgentsMemory
```